**Q: New to this. What can I do with the camera through the Zoom Video SDK for Linux, and does the same object give me other people's video?**

Your own camera is handled by `IZoomVideoSDKVideoHelper`, which comes from the root `IZoomVideoSDK` object. The Zoom plugin's video-sdk skill in Anthropic's knowledge-work-plugins repository shows `startVideo()` and `stopVideo()`, `getCameraList()` and `selectCamera(deviceID)` for camera management, and `rotateMyVideo()`, which takes 0, 90, 180 or 270.

```cpp
IZoomVideoSDKVideoHelper* video = video_sdk_obj->getVideoHelper();

video->startVideo();
IVideoSDKVector<IZoomVideoSDKCameraDevice*>* cameras = video->getCameraList();
video->selectCamera(deviceID);
video->rotateMyVideo(90);  // 0, 90, 180, 270
video->stopVideo();
```

Other people's video comes from elsewhere. To receive another user's video, subscribe to that user's `GetVideoPipe()`, which returns an `IZoomVideoSDKRawDataPipe` from the user's `IZoomVideoSDKUser` object.